# Glossary: Terms and Identifiers in the zoom-cobrowse-sdk Skill

The entries below cover terms that appear in the zoom-cobrowse-sdk skill, a reference for the Zoom Cobrowse SDK in the partner-built Zoom plugin of Anthropic's knowledge-work-plugins repository.

**`user-invocable: false`.** This setting appears in the skill's front matter and marks it as not user-invocable.

**Triggers.** The skill lists six trigger phrases: "cobrowse", "co-browse", "collaborative browsing", "agent assist", "customer support screen share" and "zoom cobrowse".

**`role_type`.** A number identifies each of the SDK's two roles. The value 1 belongs to the customer, the user sharing a browser session, whose side is integrated into the website by CDN or npm. The value 2 belongs to the agent, the support staff member who views or assists.

**HTTPS requirement.** Secure connections are mandatory for the SDK. The exception is loopback or local development hosts, which are the only places where HTTP works.

**`pincode_updated`.** This customer SDK event supplies the PIN that, in customer/agent demos, is to be the only one users see and the one used for agent join.

**`Pincode is not found` / `30308`.** The agent desk can fail with this error message and code. The skill says that this often happens when its PIN rules are ignored. Those rules are to show one clearly labeled PIN from `pincode_updated`, to use it for agent join, and to keep provisional or debug PINs from backend pre-start records away from users.